A pushed authorization request (PAR) sends the authorization values to `auth.claude.com` and gets back a short-lived `request_uri`, keeping those values out of the browser. For a confidential client in Sign in with Claude (beta), the request needs the client assertion, a short-lived JSON Web Token issued by your identity provider. An app on the user's device doesn't hold that assertion. So when a confidential client starts the sign-in inside such an app, it puts the values in the authorization URL.